`isVideoOff` and `isAudioOff` are fields of `JoinParam4WithoutLogin`, the join settings filled in by the Zoom plugin's Linux Meeting SDK bot example. The example sets `isVideoOff` to true, noting that bots typically don't send video. It sets `isAudioOff` to false, because the bot needs audio for transcription.

```cpp
param.isVideoOff = true;   // Bots typically don't send video
param.isAudioOff = false;  // Need audio for transcription
```